# Reading a job log: five Plugins API events explained

These lines come from an in-house automation job that calls the Plugins API for a Claude Enterprise organization. The log format is the job's own.

```
02:00 list plugins          200  rows=0  next_page=set
02:03 validate marketplace  429  (11th validation this minute)
02:05 upload version        413  body=230 MB
02:07 upload version        400  files too repetitive
02:09 set install setting   503  x-should-retry: true
```

**02:00.** An empty page is not the end. `GET /v1/organizations/plugins` can return few or no rows while `next_page` is set. SDK iterators other than PHP's continue automatically, as does the CLI without `--format raw`. In PHP or cURL, the caller passes `next_page` as `page` and asks again.

**02:03.** Marketplace validation allows 10 requests per minute across its two endpoints, in addition to the 300-per-minute read limit, and both are checked before the body is read. The `anthropic-ratelimit-requests-*` headers on this `429` describe the limit that refused it. On other validation responses they describe the 10-per-minute limit.

**02:05.** Upload bodies are capped at 200 MB, and validation bodies at 32 MB. Anything larger returns `413`.

**02:07.** Content scanning was on, and the version's files together unpacked to more than 50 times the size of the archive that Anthropic stores, a limit Anthropic can change. A bundled data file was trimmed. Logs are another common cause. Had the next upload met a conflicting upload in progress, the status would have been `409`, which also covers a taken name and a `content_scan` that reads `processing`.

**02:09.** The job sent several installation-setting writes for one plugin at once. Rate limits played no part. The write was resent safely two seconds later, and the job now sends such writes one at a time per plugin.